**I'm a contractor building Claude-based ticket routing for a client. What should I request from their support department?**

Ask for two things. The first is access to their existing support ticketing system, and you should plan to become familiar with it, because familiarity with the system is a prerequisite along with the access itself. The second is a sample set of historical support tickets, which you will use for testing.

Those two items come from the client's support operation. The remaining prerequisites are technical: the Anthropic SDK installed and a credential for the Claude API, such as Workload Identity Federation for a service or CLI sign-in on your own machine.